**Q: If Wealth.com notes that a trust agreement is missing pages, does the brief call that a legal defect?**

No. Wealth.com records estate insights for each document, covering problems inside the document that keep it from doing its job, such as being not executed, unsigned or missing pages. The estate-and-tax-brief skill in Anthropic's Claude for Financial Advisors plugin tells Claude to present these insights as observations to discuss, not as findings and not as a legal review. Claude is also told to note that the insights can change as documents are re-examined. A trust agreement with missing pages would therefore appear in the brief as a point for discussion, with that caveat attached.